# Timeline: the first day of an Anthropic telemetry destination

This illustrative sequence follows one `anthropic_beta_telemetry_destination`, an OpenTelemetry destination managed with the Anthropic Terraform provider (public beta).

**09:00, creation.** The apply creates the destination. Six read-only attributes describe it: `id` (unique, in the form `tdst_...`), `created_at`, `updated_at`, `state`, `header_names` and `delivery_health`. The authentication header's name appears in `header_names`; its value does not, because header values are write-only and never come back.

**09:10, a failed delivery.** The collector takes traces on a path other than `/v1/traces` and answers with a redirect. `delivery_health.traces.last_error` now reads `redirect (status 301)`, and `last_error_at` changes with it, as it always does. Other example messages are `timeout`, `connection failure`, `TLS failure`, `temporary DNS failure`, `HTTP error (status 503)` and `invalid address`, the last of which covers both a nonexistent hostname and an address that isn't publicly routable. No message includes the endpoint's response body, a header value, a network address or TLS details.

**09:30, a corrected path.** The operator sets `traces.endpoint_url` to the full URL of the collector's traces endpoint. It shares scheme, host and port with the destination's `endpoint_url`, as required, and stays within 2,048 characters. The same rules as for the destination's URL apply, except that any path is allowed. The API appends nothing and posts traces to the URL exactly as given.

**09:40, a successful delivery.** `last_success_at` takes the new time. `last_error` still shows `redirect (status 301)`, since a success does not clear the error fields. With `last_success_at` later than `last_error_at`, the operator knows that a delivery has succeeded since the failure.